**Q: I'm writing an MCP client. The user hit stop while a request was running, so I don't need the result any more. How do I tell the server?**

Send a `notifications/cancelled` notification. In the Model Context Protocol (MCP), version 2026-07-28, this message (type `CancelledNotification`) is how a client indicates that it is cancelling a request it issued earlier. It signals that the result will be unused, so any processing tied to that request SHOULD cease.

Put the ID of the request in `params.requestId`; it MUST correspond to a request that your client previously issued. Since this is a JSON-RPC notification, no response is expected. Because of communication latency, the notification MAY also reach the server after the request has already finished.